Reasoning that Claude carries out after one tool call and before the next differs from the status note that it writes for a user at the same stage. The reasoning is called interleaved thinking, and the note is a progress update. Neither rules out the other, so a Claude Sonnet 5.6 response may hold just one kind or the two together. To show only the notes, use the Messages API beta `thinking-display-updates-2026-08-18` with `display` set to `"updates"`.